**Q: The Adspirer plugin for Claude only handles Google and Meta ads, right?**

No, its coverage is wider than those two. The Claude marketplace listing for Adspirer Advertising Agent names eight ad platforms that can be run from Claude:

- Google Ads
- Meta Ads, covering Facebook and Instagram
- TikTok Ads
- LinkedIn Ads
- Microsoft Advertising (Bing)
- Amazon Ads
- Walmart Connect
- ChatGPT Ads

Google and Meta are therefore two of eight entries. An advertiser who also buys placements on TikTok, LinkedIn, Bing, Amazon, Walmart or ChatGPT will find those platforms on the list as well. All eight are run through Adspirer's hosted MCP (Model Context Protocol) server.